Before a planning meeting, Devon, who administers software for an architecture practice, needs to tell the partners what their choices are for letting employees use the company's assistant through phone apps. The practice has a Claude Enterprise plan.

The Mobile app restriction menu in Claude's Organization settings gives Owners on Team and Enterprise plans three options:

- **No restriction** leaves members able to reach the organization from the Claude mobile apps.
- **Block unmanaged apps** allows only Claude for Intune, which is for iOS, on Enterprise plans that have set it up.
- **Block all mobile apps** blocks access to the organization from the Claude mobile apps.

Devon can present these three as the full list. Whichever the partners pick, Claude on the web and Claude Desktop are unaffected, and push notifications may still arrive.